A founder hiring her first US salesperson notices a sentence in the template letter saying either side can end the job at any time, and she is tempted to delete it as unfriendly. That sentence is at-will language. The hiring-review skill of Anthropic's employment-legal plugin (GitHub repository anthropics/claude-for-legal) defines employment-at-will as meaning that either party can terminate without cause or notice, subject to statutory exceptions.

According to the skill, the concept exists only in the US, where it is the default in most states. US offer letters often include the language to defeat implied-contract arguments, which explains its place in her template. In Step 5 of the workflow, Claude is told to check that at-will language is present when the jurisdiction is the US and that nothing elsewhere in the letter undermines it.